Creating tasks (add-tasks), marking them done or reopening them (complete-tasks), searching them (find-tasks), changing their date, owner or text (move-tasks), planning a day or week (plan-my-day), working with project boards (project-boards) and reaching other areas of GoHighLevel (more-gohighlevel-tools) are seven jobs, each handled by its own skill. All seven skills come with the Task Manager for GoHighLevel plugin in the Claude marketplace.